A person who wants Anthropic's Claude on a mobile device can choose by operating system. If the device runs Android, the matching interface is Claude for Android. If it runs iOS, the matching interface is Claude for iOS. Both major mobile platforms are therefore covered, and these two apps account for two of the five interfaces through which Claude can be accessed.